**Q: I assume the fixed asset entry in the finance plugin's journal-entry skill only does straight-line depreciation. Correct?**

It isn't limited to straight-line. In Anthropic's finance plugin (anthropics/knowledge-work-plugins), the journal-entry skill lists three methods for the `fixed-assets` type: straight-line, declining balance and units of production. This type records depreciation and amortization for fixed assets and intangibles. The skill tells Claude to pull the fixed asset register or depreciation schedule and calculate the period's depreciation by asset class and method. The entry then debits depreciation expense, split by department or cost center, and credits accumulated depreciation. Like every entry from the skill, it should be reviewed by a qualified financial professional before posting.